`request completed` is the text to search for in the `mcp-proxy` log after a test tool call through a Claude Enterprise MCP tunnel. Two results leave the tunnel unverified. In the first, the proxy's log has no such line for the call. In the second, the line exists, but its `status` (the MCP server's response) is neither `200` nor `202`. Both lead to the same next step, which is to find where the request failed. A `401` logged before the member signed in to the connector is normal and isn't one of these cases.